# Worked example: adding an exclusion to an srt profile grant

A developer uses Anthropic Sandbox Runtime (srt) on Windows (alpha) with the profile grant applied, so sandboxed commands can read listed directories of her profile. She wants one path kept out permanently, as an exclusion. With her sessions closed, she runs:

```
srt-win profile grant --exclude <path>
```

**A root is forgotten.** An earlier session left a kept write root on a directory above `<path>`. The grant forgets it and names it under `forgottenRoots`, as it would for a root that is the exclusion or lies inside it. The root's inheriting allow would otherwise reach the excluded store, and a session asking for that root is refused anyway.

**A new item becomes readable.** She had recently added an item to a directory that is granted child by child. Such an item turns readable only at a refresh, and a refresh needs sessions closed, so this run picks it up.

**An old allow remains.** Suppose the access list on `<path>` can no longer be written and an earlier run's allow sits on the object itself. The reported item's `reason` supplies the fix, which she runs from an elevated prompt (the object's owner could also run it), followed by the grant:

```
icacls "<path>" /remove:g "*<sandbox group SID>"
srt-win profile grant
```

Had the entry been a copy inherited from a directory above, the first command would have been `icacls "<path>" /inheritance:e`.

**Checking.** `srt-win profile status` looks again at every exclusion whose deny could not be written. One opened up since the grant shows as `unprotected` at the next session start, and one that can now be denied is denied at the next grant run. Only a run that was cut short makes the grant read as incomplete.